Jin built a simple assistant that looks up passages in his hotel chain's operations manuals and passes them to Claude. It works, but front-desk staff say the answers too often miss. He wants to know what to add next.

Jin's setup is a basic Retrieval Augmented Generation (RAG) pipeline, meaning Claude answers with help from a company's own documents. Anthropic's Claude Cookbook RAG guide (July 2, 2024) improves such a pipeline with two advanced techniques: summary indexing and re-ranking with Claude. Level 2 of the guide introduces summary indexing, and Level 3 combines summary indexing with re-ranking. In the guide's recorded run, which used Claude 3 Haiku for generation and Claude 3.5 Sonnet as the judge, the targeted improvements lifted end-to-end accuracy from 71% to 81%. Jin should expect different absolute values on current models.